The computer use toolset, declared as `{"type": "computer_toolset_20260801"}`, gives Claude screenshot, mouse and keyboard control of a desktop that the developer's application operates. Enabling it takes one entry in the `tools` array of a Messages API request, and the request is sent without any beta header. Claude Opus 4.7, Claude Opus 4.6, Claude Sonnet 4.6 and Claude Opus 4.5 are exceptions: they support computer use only through the earlier `computer_20251124` tool version, which does require a beta header.

```json
{"type": "computer_toolset_20260801"}
```